**Plain TypeScript, no React. What's the full pattern for keeping an MCP App in sync with Claude's theme?**

Write one function that applies whichever host context fields are present, then use it both for the initial context and for updates:

```ts
import {
  App,
  applyDocumentTheme,
  applyHostFonts,
  applyHostStyleVariables,
  type McpUiHostContext,
} from "@modelcontextprotocol/ext-apps";

function applyHostContext(ctx: Partial<McpUiHostContext>) {
  if (ctx.theme) applyDocumentTheme(ctx.theme);
  if (ctx.styles?.variables) applyHostStyleVariables(ctx.styles.variables);
  if (ctx.styles?.css?.fonts) applyHostFonts(ctx.styles.css.fonts);
}

const app = new App({ name: "my-app", version: "1.0.0" });

app.addEventListener("hostcontextchanged", (changed) => applyHostContext(changed));

await app.connect();
const initial = app.getHostContext();
if (initial) applyHostContext(initial);
```

The argument is a `Partial` with presence checks because `hostcontextchanged` updates carry only the fields that changed. The listener is added before `connect()` so that an early update isn't lost, and the initial context is applied only when `getHostContext()` returns one.